Suppose a Claude subscriber has spent 50% of the weekly limit on Fable models and 30% on other Claude models, 80% in total. One action brings that total down to 30%: the Fable share is returned and the non-Fable share stays. The five-hour window, on accounts that have one, is handled differently and refills completely, whichever models consumed it. The action is a Fable limit reset, given to eligible paid plans in the Claude Fable 5.2 launch offers and covering Fable 5.2, Fable 5.1, and Fable 5.